**Decision Guide: Maintaining Skills Installed with Legal Builder Hub**

The Legal Builder Hub plugin in the Claude marketplace handles community legal skills through seven listed components: auto-updater, cold-start-interview, customize, disable, registry-browser, related-skills-surfacer, and registry-sync. Three of them, auto-updater, disable, and customize, address upkeep after skills are installed. The situations below point to the right one.

**You suspect an installed skill has a newer version.** Ask auto-updater, with a request such as "check for updates" or "update my skills". It checks your installed community skills and presents a diff, which shows what the update would change. The update goes ahead only after you give explicit approval.

**A skill should be silent for a while, but you want to keep it.** Choose disable, triggered by "disable [skill]" with the skill's name filled in. It applies to community skills installed through the hub, and it switches a skill off without removing its files. The same component is the choice when you want that skill's hooks to stop firing.

**One part of your setup no longer fits.** Turn to customize. It guides you through changes to your Legal Builder Hub profile, so that you can alter one thing without going through the whole cold-start interview (the practice-profile interview run by cold-start-interview) a second time. The practice profile, the installed starter pack of skills, and the watched registries, which are the skill registries the hub follows, can all be adjusted this way.

The object of the change separates the three: auto-updater changes a skill's version, disable changes whether a skill is active, and customize changes your profile.